**Agent points at one hostname for our MCP server, vault credential at another. Same backend, so OK?** *Both are defined with the Anthropic Terraform provider. We have two addresses for historical reasons, and I used whichever I had handy.*

Use one address in both places. The API pairs a vault credential with an agent's MCP server by URL alone, so the fact that both hostnames lead to the same backend plays no part in the match.

Set `mcp_server_url` on the `anthropic_beta_vault_credential` to the same URL that appears in the agent's `mcp_servers` entry. If the agent's entry uses `https://mcp.example.com/tools`, the credential's `mcp_server_url` has to be `https://mcp.example.com/tools` too. Whenever you edit the URL on one resource, make the same edit on the other.